A legal ops analyst notices that the team's standing setup lists one review threshold while the notes for a current acquisition list another. She needs to know where the deal's details are stored and which number the assistant will follow.

In the corporate-legal plugin from Anthropic's claude-for-legal repository, the cold-start-interview skill's `--new-deal` setup writes each deal's answers here:

```
~/.claude/plugins/config/claude-for-legal/corporate-legal/deals/[code-name]/deal-context.md
```

`[code-name]` is the deal code name given in the interview. The house approach sits separately in the plugin config, `~/.claude/plugins/config/claude-for-legal/corporate-legal/CLAUDE.md`.

The plugin's skills read both files: the plugin config for the house and `deal-context.md` for this deal. When the two conflict, `deal-context.md` takes precedence. For her acquisition, the threshold in the deal file is the one that applies.